**I'm new to the Jaz Accounting plugin for Claude. How do I find out everything it's able to do?**

Ask the agent directly. The Jaz Accounting listing in the Claude marketplace says that asking the agent "what can you do?" gives you the full map of its operations.

```
what can you do?
```

The question is useful because of how the extension loads its tools. According to the listing, 358 operations are reachable, yet the extension lists only 3 meta-tools and loads the needed operations on demand. The operations are not all loaded at once, and that short question is the listing's stated way to see the whole set.